**`ant apply` says my deployment was edited, but it wasn't**

*Older CLI install. No Console changes, no pause. Why the refusal?*

The CLI version may be the cause. Some older versions of `ant apply`, the `ant` command that syncs Claude API resources with files, mistake the `async_tools` field in the deployment response for an outside edit and refuse. Updating to CLI version 2.18.0 or later avoids that false alarm.

Refusals can still occur after upgrading. Starting with 2.18.0, a deployment that was paused or unpaused since its last apply is refused, including when the server itself paused it after a failed run. In that case, verify that nobody made other changes to your resources, then pass `--force` for that one apply.